Tool results come first and the user's text comes after them when both go into one `user` message of an async tool loop on the Claude Messages API. Anthropic's Python tutorial sends a single user message, and supporting follow-ups means keeping their text in separate storage. The reason lies in these lines, which drop the last message and rebuild it from results alone:

```python
if last_results:
    messages.pop()
for result in results:
    last_results[result["tool_use_id"]] = result
messages.append({"role": "user", "content": list(last_results.values())})
```

Building each `user` message, text included, should become the job of this helper, `add_results`.